EncryptedSharedPreferences is where the Zoom plugin's PKCE guide keeps the code verifier on Android. The verifier is the random string that an app generates at the start of a PKCE (Proof Key for Code Exchange) flow with Zoom OAuth. The guide's Kotlin example creates the preferences with `EncryptedSharedPreferences.create(...)`, leaving the arguments elided, and writes the verifier under the key `"pkce_verifier"`. The Zoom plugin is a partner-built plugin in Anthropic's knowledge-work-plugins repository on GitHub.

```kotlin
val encryptedPrefs = EncryptedSharedPreferences.create(...)
encryptedPrefs.edit().putString("pkce_verifier", verifier).apply()
```